**Access Transparency appeared after we added a key**

*Q: Our admin attached a customer-managed key to a Claude Platform workspace, and now Access Transparency is on for it. Nobody asked for that. Where's the toggle to disable it?*

There is no way to disable it: Access Transparency can't be turned off. What you're seeing is a known effect. Attaching a customer-managed key, which is an encryption key you hold in AWS KMS, Google Cloud KMS, or Azure Key Vault, can turn on Access Transparency for the workspace it's attached to.

Removing the key isn't a way back either, because attaching a key is permanent and it can't be detached. Expect the same possibility for any other workspace that gets a key.